An event planning agency already exposes its venue database through an MCP server. To let Claude use it, a developer wrote relay code that translates each of the server's tools into a tool definition and forwards every call. She would like to delete that layer, and the app currently runs on Amazon Bedrock.

The MCP connector is the Claude Platform feature for connecting Claude to an MCP server. It is in beta on three platforms: the first-party Claude API, Claude Platform on AWS and Microsoft Foundry. Bedrock does not support it, and neither does Google Cloud Vertex AI.

She has two routes. Moving these requests to Claude Platform on AWS, which Anthropic operates and which is separate from Bedrock, gives her the beta connector. Staying on Bedrock means keeping the relay, which continues to work because ordinary tool use is generally available on all five platforms.